The `files` argument of `client.organization.plugins.versions.create` in the Anthropic Python SDK takes a list, and an archive goes into it as a file opened in binary mode. The plugin ID is the first argument, and `release_notes` carries the text describing the upload. The call targets the Claude Enterprise Plugins API, requires `write:plugins`, and works for organization-owned plugins in a `manual` marketplace.

```python
client = anthropic.Anthropic()

with open("dist/sales-toolkit.zip", "rb") as archive:
    version = client.organization.plugins.versions.create(
        "plugin_01Hq3vX8kZcN2mB7pR4tY9wL",
        files=[archive],
        release_notes="Adds the call-prep command.",
    )
```